An auction house's lot-description service, written in Go, counts overloads by checking for status 529, yet its raw logs show `overloaded_error` more often than the counter does. Status matching in the Claude API SDKs goes by HTTP status and error code, not by `error.type`, and two cases slip past a 529 handler.

A 503 response with type `overloaded_error` counts as a 5xx, not as a 529. An error event in a stream never matches a status or an error code's class, because its HTTP status is the stream's 200 or is missing.

Counting by `error.type` covers both. In Go, fill a `*anthropic.Error` with `errors.As(err, &apierr)`, or `errors.As(stream.Err(), &apierr)` for a stream, and check `Type()`. The equivalent is `Type` in C#, `type()` in Java, `getType()` in PHP, `error_type()` in Rust, and `type` in Python, TypeScript, and Ruby.